**Q: After switching models, Claude Code printed `couldn't confirm it was saved as your default (~/.claude/settings.json is still being written)`. Is my new default lost?**

It may still be saved. This notice doesn't report a failed write. It means that Claude Code's write of your model pick to the user settings file, `~/.claude/settings.json`, hadn't finished after three seconds. The write carries on in the background, so the outcome wasn't known when the notice appeared. There are two ways to settle it: start a new session and see which model it opens with, or run `/model <name>` again with the model you want as your default.